# Code review: a Get Review Item call for Claude Platform on AWS

A developer whose team uses Claude Platform on AWS submitted this script to read a flagged message through Get Review Item, the beta Compliance API endpoint `GET /v1/compliance/review/items/{item_id}`:

```bash
curl https://api.anthropic.com/v1/compliance/review/items/$ITEM_ID \
    -H 'anthropic-version: 2026-10-21' \
    --user "$AWS_ACCESS_KEY_ID:$AWS_SECRET_ACCESS_KEY"
```

**Comment 1: the host belongs to another platform.** `api.anthropic.com` serves the direct Anthropic API. On Claude Platform on AWS, the request goes to a regional address, `https://aws-external-anthropic.$AWS_REGION.api.aws`, followed by the same path.

**Comment 2: the SigV4 setup is incomplete.** SigV4 is AWS's request-signing scheme, and `--user` supplies only the key pair. The AWS form of this call also has `--aws-sigv4 "aws:amz:$AWS_REGION:aws-external-anthropic"`, which names the region and the service string `aws-external-anthropic`, and the session token in the `x-amz-security-token` header.

**Comment 3: no workspace is named.** Alongside the signing options and the version header, the AWS call identifies the workspace with `anthropic-workspace-id: $ANTHROPIC_AWS_WORKSPACE_ID`.

**No change needed:** the `anthropic-version` line is already right.

The revised script:

```bash
curl https://aws-external-anthropic.$AWS_REGION.api.aws/v1/compliance/review/items/$ITEM_ID \
    -H 'anthropic-version: 2026-10-21' \
    --aws-sigv4 "aws:amz:$AWS_REGION:aws-external-anthropic" \
    --user "$AWS_ACCESS_KEY_ID:$AWS_SECRET_ACCESS_KEY" \
    -H "x-amz-security-token: $AWS_SESSION_TOKEN" \
    -H "anthropic-workspace-id: $ANTHROPIC_AWS_WORKSPACE_ID"
```

Note that `$AWS_REGION` now appears twice, once in the hostname and once in the `--aws-sigv4` value. A 404 from this endpoint means the message doesn't exist, isn't flagged or can't be read with the credential in use.